A backend developer, Tunde, is writing a helper that looks up what a role is allowed to do. His first draft accepts the role's name as people say it in the office, and he is unsure which values really belong in the URL.

List Compliance Role Permissions in the Claude API takes two path parameters, both strings. `org_uuid` is the organization's UUID. `role_id` is the role's tagged ID, which looks like `rbac_role_abc123`. Tunde's helper should therefore accept those two identifiers and place them in the path:

```bash
ROLE_ID=rbac_role_abc123
curl https://api.anthropic.com/v1/compliance/organizations/$ORG_UUID/roles/$ROLE_ID/permissions \
    -H 'anthropic-version: 2026-10-21' \
    -H "Authorization: Bearer $ANTHROPIC_COMPLIANCE_API_KEY"
```

The organization UUID comes first, after `/organizations/`, and the role ID follows `/roles/`.